**So Claude can never see the secret in a Claude Tag Bundle credential? I want to tell my team it's impossible.**

Don't say impossible, because one path remains. Claude Tag does not hand Claude the secret of a Bundle credential, the stored key or password used for calling an outside service from Slack. The Claude Tag API (beta, Claude Enterprise organizations only) doesn't return it either: none of its responses contain the secret.

The gap is the outside service. Claude reads whatever that service sends back, so if a response repeats the secret, Claude sees it. A service that echoes the incoming authorization header in its response body would expose the secret this way.